**Finding out that a mount, copy or working directory failed (Claude Managed Agents, Amazon Bedrock)**

A failed mount, a failed copy, or a `working_directory` that cannot be created needs some way to reach the caller. In a beta Claude Managed Agents session on Amazon Bedrock that holds an `s3_mount` or `s3_object` resource, these problems arrive as `session.error` events. Code that handles them should not assume one of those three reasons, since the same event can carry other causes too.